**What `max_tokens` must cover on thinking models**

`max_tokens` counts more than the visible answer on Claude models where thinking is always on (for example, Claude Opus 5.6 and Claude Sonnet 5.6) or on by default (for example, Claude Haiku 5.5 and Claude Sonnet 5.5). Thinking tokens count toward it as well. This matters when migrating a Messages API request off a prefill, the final `assistant` message accepted by Claude 4.5 and earlier models. Set the value for the whole response, not merely for the short answer.